What began as a tidy pre-pull-request routine for Claude Code has swollen to several hundred lines. Dmitri, who maintains an open-source calendar library, finds steps, background essays and pasted shell commands all mixed in one file.

That file is the `SKILL.md` of a Claude Code skill, a folder that packages a repeated procedure, and `SKILL.md` should stay lean. Its job is to describe what to do. Heavy material belongs in side files in the same folder: long explanations go into a file such as `reference.md`, linked from `SKILL.md` and read only when Claude needs the depth, while executable scripts go into files such as `check.sh`, which Claude runs without loading their contents into context. Dmitri splits his file along those lines, leaving the name, description and steps in `SKILL.md` and moving the depth and the tools beside it.